**API key via MCP elicitation form: allowed?**

*Need the user's API key. Add a field to the form?*

No. In the Model Context Protocol (MCP), version 2026-07-28, servers **MUST NOT** request sensitive information such as passwords or API keys through form mode elicitation, the mode that collects structured data from the user with a JSON schema. Access tokens and payment credentials fall under the same ban.

For secrets like these, servers **MUST** use URL mode elicitation, which sends the user to an external URL so the interaction does not pass through the MCP client.

"Sensitive" here means secrets and credentials that grant access or authorize transactions. A name, email address or username is not categorically prohibited in a form. Asking for one is at the server's discretion, subject to the user's ability to review and decline.